Months of chat text and command output have piled up on the server behind an aquarium-maintenance agent. Storage costs are rising, and the developer searches for a platform setting that would prune the files after a while.

With self-hosted sandboxes for Claude Managed Agents (beta), those files are outside Anthropic's reach. Conversation content and tool outputs pass through the worker, the process that she runs to serve sessions, and they stay in her environment. Once content is delivered, Anthropic has no visibility into what the worker does with it and cannot enforce retention there.

Whether the data is kept, redacted or deleted is her decision, made under her own policies and carried out with her own tooling. She picks a retention period for the logs and schedules the deletion job on her server.